Shipping a production deployment, watching logs as they arrive, and adjusting project configuration can all be done without leaving the coding environment when Vercel's platform is brought into Claude Code. That integration is the job of the Vercel plugin, listed in the Claude plugin marketplace, which places Vercel's deployment platform within the development workflow and supports each of those three tasks.